# Review comments on a proposal to adopt MCP tunnels on Claude Platform

The proposal under review plans to reach private Model Context Protocol (MCP) servers through an MCP tunnel on Claude Platform. Five statements in it need correction.

**"The tunnel has an uptime guarantee."** It has none. The feature is a research preview on the Claude API, supplied "as-is" without uptime, support, or continuity commitments. Cloudflare, which provides the transport, promises no availability for it, and Anthropic can modify or end the feature at any time. Add a step for requesting access at https://claude.com/form/mcp-tunnels.

**"Staff on claude.ai will share this tunnel."** Using the servers from claude.ai takes a separate MCP tunnel in Claude Enterprise, whose network requirements and security model are its own.

**"It is generally available and ZDR-eligible."** Neither holds. The beta header is `mcp-client-2026-11-21`, and zero data retention (ZDR) eligibility does not extend to this feature.

**"Any Claude model works."** Support covers a specific list: claude-haiku-4-5-20251001, claude-haiku-5-5, claude-sonnet-4-6, claude-sonnet-5, claude-sonnet-5-5, claude-sonnet-5-6, claude-opus-4-5-20251101, claude-opus-4-6, claude-opus-4-7, claude-opus-4-8, claude-opus-5, claude-opus-5-5, claude-opus-5-6, claude-mythos-preview, claude-mythos-5, claude-mythos-5-1, claude-mythos-5-2, claude-fable-5, claude-fable-5-1, and claude-fable-5-2.

**"Cloudflare sees nothing, so OAuth is redundant."** Both halves are wrong. Cloudflare cannot read request or response payloads, since your proxy (Anthropic's routing component, run in your network) terminates inner TLS with a certificate only you hold, but it does receive connection metadata. OAuth is one of three independent layers. Outer mTLS between Anthropic and the transport provider, with IP validation, keeps unauthorized clients off the tunnel. Inner TLS from Anthropic's back end to the proxy blocks payload inspection in transit. OAuth on each MCP server is what prevents authenticated tunnel traffic from using tools without authorization.